# How to read a `Grep` result in each mode

The `Grep` tool in the TypeScript Agent SDK returns a `GrepOutput`, and the fields worth reading depend on its `mode`.

**Step 1: start from the guaranteed fields.** Only `numFiles` and `filenames` are always there. The rest are optional: `mode`, `content`, `numLines`, `numMatches`, `totalFiles`, `totalLines`, `appliedLimit`, `appliedOffset`, `timedOut` and `stoppedByMessage`.

**Step 2: branch on `mode`.** `"files_with_matches"` yields a file list, `"content"` yields content with matches, and `"count"` yields the number of matching lines per file.

**Step 3: choose the total that belongs to the mode.** Pagination means that only part of the results is listed.

- In `files_with_matches` mode, `totalFiles` is the number of results before pagination. It needs Claude Code v2.1.208 or later.
- In `content` mode, `totalLines` is the number of lines before pagination. It needs Claude Code v2.1.210 or later.
- In `count` mode, `numFiles` and `numMatches` already cover the full result set. Before Claude Code v2.1.208, a `head_limit` or `offset` input that shortened the listed entries shortened these totals too.

**Step 4: label counts with the right unit.** `count` mode normally counts matching lines. It counts matches when two conditions hold together: the `multiline` input is `true`, and the pattern can match a line break.

```typescript
function grepTotal(out: GrepOutput): string {
  switch (out.mode) {
    case "files_with_matches":
      return `${out.totalFiles ?? out.numFiles} files`;
    case "content":
      return `${out.totalLines ?? out.numLines ?? "unknown"} lines`;
    case "count":
      return `${out.numMatches ?? "unknown"} in ${out.numFiles} files`;
    default:
      return `${out.numFiles} files`;
  }
}
```

The `default` branch covers a result in which the optional `mode` is absent.